**Once policy-diff finds a gap, where does it go?**

It goes to gap-surfacer. The policy-diff skill (`/regulatory-legal:policy-diff`), part of the regulatory-legal plugin in Anthropic's claude-for-legal GitHub repository, compares a changed regulation against your indexed policy library and rates each requirement's gap as None, Partial or Full. A Partial gap means the policy addresses some of the requirement but misses part of it, and a Full gap means the policy contradicts the requirement or doesn't address it. Every Partial or Full gap is handed to the gap-surfacer skill, where it becomes a tracked item with an owner and a deadline.